The setup token of a Claude Enterprise MCP tunnel is needed for setup only; an install that is already running does without it. The token stays powerful, though: until it is revoked or expires, whoever holds it can add or revoke a certificate authority (CA) on the tunnel. With the **Setup token** certificate option, ask an Owner to revoke it as soon as setup passes, under **Setup tokens** on the tunnel's page in claude.ai.